A reply such as "Treasury Hot and Cold Storage" is a valid way to choose wallets for a Tres Finance data collection run, but names cannot go into the `triggerCommit` mutation unresolved. Claude is instructed to convert the conversational answer into internal account `id` values first. Where it cannot confidently match a wallet the user named, the instruction is to request clarification and not to guess. These rules govern wallet selection in the tres-data-collection-commit skill of the TRES Finance plugin for Claude Code.